An operations lead at a food distributor has a marked-up policy fix in hand and is tempted to paste it straight into the live document and mark the issue done.

The memo she holds came from the `policy-redraft` skill in the regulatory-legal plugin of Anthropic's claude-for-legal repository, and it is a proposal, not an approved change. Its before-applying checklist sets out five steps:

```
- [ ] Confirm this is the current approved version of the policy being redrafted.
- [ ] Verify the rule status and effective date (Federal Register docket, or outside counsel).
- [ ] Get the policy owner's review.
- [ ] Follow your policy-change approval process.
- [ ] Update the gap tracker when applied and approved — not before.
```

The gap tracker is the plugin's record of open gaps between policies and rules, so her entry stays open until the change is both applied and approved.